Evaluation criteria are the specific requirements that you define for a prompt's output. According to Claude Academy's course Claude with Google Cloud's Vertex AI, they help the evaluation model, the model that grades the outputs, do its grading consistently, and they give you clear targets for improvement. For the course's athlete meal-planning prompt, the criteria are a daily caloric total, a macronutrient breakdown, and meals with exact foods, portions and timing.